Daniel, a freelance web developer, juggles a dozen client repositories. He has started adding an ignore line to each one so that his personal Claude Code settings never land in a client's commit history.

Most of that work is unnecessary. `.claude/settings.local.json` holds his personal settings for one project, and Claude Code keeps it out of git itself. On its first write to that file in a git repository that doesn't already ignore it, Claude Code adds this pattern to his global git excludes file:

```text
**/.claude/settings.local.json
```

Because the excludes file is global, the local settings file then stays out of his commits in every repository.

The exception is a file made by hand. If Daniel created `.claude/settings.local.json` himself and Claude Code has not yet written to it, adding it to `.gitignore` is his job.